Before agreeing to chat through a shared phone, a host at a homestay asks her guest, Ben, what happens to their voices afterward. Ben remembers that he once chose to share his voice recordings in Claude, so he isn't sure what to tell her.

For live translation, Claude's feature for in-person conversations across two languages, the answer is the same either way. After what both people say is converted to text, Anthropic deletes the audio, even if the user has chosen to share voice recordings. The conversation itself is saved as text in Ben's chat history. Live translation chats aren't used for training. Ben should also tell his host that AI is translating before he taps "Start."

Live translation is in beta on Pro, Max, and Ultra plans, in Claude for iOS (iPhone only) and Claude for Android.